A roundtrip that fails and a roundtrip that times out get the same label, `"failure"`, when Anthropic tests a configured KMS key by encrypting and decrypting with it. Only a roundtrip that succeeded earns `"success"`. A client finds one of these two strings in the `status` field of the response from Validate External Key, an endpoint in the Claude API's beta organization API.